A regional sales director loses momentum on deals because confidentiality agreements sit with legal for hours of markup. Anthropic's case study on GC AI, a Claude-powered legal platform, includes a quote attributed to Co-founder and CEO Cecilia Ziniti about a legal team supporting a global sales organization closing deals across dozens of countries. Before GC AI, the quote says, a single NDA (nondisclosure agreement) redline cycle, meaning a round of marking up changes, "could take half a day between research, markup, and internal review." With the team's playbook loaded, attorneys run contracts through GC AI and get "a first-pass redline with cited reasoning in minutes." The quote adds that the team absorbed a 30% increase in deal volume without adding costs to the legal team.